**Code review: a Python settings module for Claude Haiku 5.5**

```python
MODEL_IDS = {
    "claude_api": "claude-haiku-5-5",
    "bedrock": "claude-haiku-5-5",
    "bedrock_runtime": "claude-haiku-5-5",
}
MAX_OUTPUT_SYNC = 300_000
THINKING_CONTROL = "budget_tokens"
SHARE_THINKING_ACROSS_ANY_ACCOUNT = True
```

These names are the application's own constants. Several of their values are wrong for Claude Haiku 5.5.

**Model IDs.** The first entry is right, and the same `claude-haiku-5-5` string serves Microsoft Foundry, Claude Platform on AWS, and both the Google managed and Anthropic managed versions of Claude Models on Google Cloud. Amazon Bedrock needs `anthropic.claude-haiku-5-5`, and Amazon Bedrock (bedrock-runtime) needs `global.anthropic.claude-haiku-5-5`.

**Output limit.** Synchronous Messages API responses from Claude Haiku 5.5 stop at 128K tokens. The 300K figure belongs to the Message Batches API and applies only with the `output-300k-2026-03-24` beta header. If other models are added later, that header also covers Claude Opus 4.6, 4.7, 4.8, 5, and 5.5, along with Claude Sonnet 4.6, 5, and 5.5.

**Thinking control.** `budget_tokens` belongs to extended thinking, the manual mode on earlier models. Claude Haiku 5.5 supports adaptive thinking, in which the model settles how much to think and the effort parameter steers it. The Claude API default for effort is `medium`.

**Sharing thinking blocks.** This flag should be removed. A thinking block, which Claude Haiku 5.5 produces when it thinks, is usable only in its originating account or in an account linked to it.